Bookmarking seemed sensible to the developer of a harbour berth-scheduling service: store the last event seen from the agent's session, and after a dropped connection fetch only what comes after it. Every so often a tool call slips through and a ship's berth request sits unanswered.

The bookmark is the cause. In Claude Managed Agents sessions with async tools (beta header `managed-agents-2026-04-01`), an event can become readable later than an event that follows it. A call that appeared late can sit before the bookmark and never be read.

To find the calls that still wait on the client after a reconnect, the service first lists the session's threads and then lists the events of each thread from the start. It doesn't resume from the last event it read.